**The `instructions` field of `DiscoverResult`**

`instructions` is an optional string in `DiscoverResult`, which a Model Context Protocol (MCP) server returns for `server/discover` in specification version 2026-07-28. It holds natural-language guidance describing the server and its features. Clients can use it to improve an LLM's understanding of the available tools, for instance by including it in a system prompt. The text should focus on helping the model use the server effectively and should not duplicate information already in tool descriptions.

```json
"instructions": "This server provides weather and resource utilities. Prefer `get_weather` for forecast lookups."
```